Formatting and notebook structure in the anthropics/claude-cookbooks repository are validated by pre-commit hooks. Contributors have a manual step as well: before a commit is made, they are to run `make check`, which combines a format check with lint. Both points appear under Quality checks, the fifth of the Key Rules in the Claude Cookbooks CLAUDE.md.